A chess-analysis Mac app needs to select a Claude model, and its developer is unsure how to name one, particularly an ID that her installed package version does not list.

Claude for Foundation Models, the beta Swift package for Apple's Foundation Models framework, identifies models with values of type `ClaudeModel`. There are two ways to get one. A compiled-in constant works when the package knows the model. Below, `auth` is her credential:

```swift
ClaudeLanguageModel(name: .opus5_5, auth: auth)
```

For an ID that isn't compiled in, she constructs the value and states its capabilities, meaning what the model accepts:

```swift
let model = ClaudeModel(
  id: "claude-experimental-x",
  capabilities: .init(samplingParams: false, effortLevels: [.low, .high])
)
ClaudeLanguageModel(name: model, auth: auth)
```

The package reads those capabilities to choose request fields, because a field the model rejects causes a hard error.